**I assume that when Claude searches Claude Academy it can narrow results to, say, just one product. Correct?**

Correct. The Claude Academy connector includes a read-only tool called `search_academy`, and it offers filters for both kind and product. The tool searches across the four kinds of material on Anthropic's learning site: courses, lessons, tutorials, and use cases. Filtering by kind limits results to one type of item, and filtering by product limits them to a product that Claude Academy covers, such as Claude Cowork or Claude Code. A request such as asking Claude to find a course on a topic is the sort of job `search_academy` is built for.